`upload`, a method on the Files API client in the Anthropic Rust SDK, receives an `Upload` value and returns a file object. The call is written `client.files().upload(upload).await?`. On the returned object, the `id` field identifies the uploaded file, and that ID is what a content block inside a message uses to point to it.

```rust
let file = client.files().upload(upload).await?;
let question = MessageParam::user([
    DocumentBlockParam::from_file_id(&file.id).into(),
    ContentBlockParam::text("Summarize this report."),
]);
```

Here `&file.id` links the document block to the file that was just sent.